Routing requests from Auto, the model router in unified Claude (beta for Enterprise plan organizations), are the requests in which a Claude model reads a chat's opening message to pick a model. Anthropic normally keeps them for 28 days. It keeps a request longer if it's flagged for safety, if it's under a legal hold, or if the organization's agreement with Anthropic sets a longer period. These requests aren't currently part of data exports, and the same terms that cover the organization's chats apply to them.